Both your team and Anthropic can read one of the data categories kept under Enterprise Frontier Safeguards, Anthropic's beta feature. Prompts and responses are never part of that category. What it does hold is Safety Cases, Safety Notices, and the Safety Case Responses that come from your organization, and together these three are called Safety Correspondence.